Jun added package-level instructions yesterday, but he cannot tell whether Claude Code is seeing them. He has been quizzing Claude about the rules to guess what it loaded. He has a second worry as well: the instruction file that his team committed long ago has grown long, and he wants to cut it down.

Two Claude Code commands cover these needs. To confirm which CLAUDE.md files loaded, Jun runs this in his session and checks the list under **Memory files**:

```text
/context all
```

If he started from `packages/api/`, the list should include `packages/api/CLAUDE.md` and the root `CLAUDE.md`, since files from the working directory and its parents load at launch. Subdirectory files load on demand.

To trim a CLAUDE.md file that is already checked in, he runs the checkup command:

```text
/doctor
```